**Q: Are there services a self-hosted Claude Managed Agents server talks to only if I set them up? I'd like to know what I'm opting into.**

Yes, several outbound connections exist only after you configure them:

* An OpenTelemetry collector.
* The identity providers that you list for single sign-on.
* A secret manager or a key management service.
* The services that issue the server's credential for that secret manager or key management service.
* Any further service that you configure the server to call.

The fourth item is easy to miss. Adding a secret manager can bring more than one destination, because the server also contacts whichever services issue its credential for it. Leave these features unconfigured and the server doesn't connect to them.